**Do model requests use cloud credentials that already exist on the SSH host?**

An SSH host may have Google application default credentials, an Azure managed identity or CLI sign-in, or AWS material such as a profile, SSO cache, or instance or container role. In an SSH remote session of Claude Desktop on third-party (3P), the remote Claude Code engine ignores all of these for model requests whenever Claude Desktop passes it the session's credential. That passing is skipped when a launcher on the host starts Claude Code or the credential kind requires a host sign-in. Hooks, commands, and local MCP servers execute as the SSH user, so the host credentials may remain usable to them.